**Structured outputs as a replacement for format prefills**

Structured outputs is the Claude Platform feature built specifically to make Claude's responses follow a given schema. It takes over from prefills (partial assistant messages for Claude to continue) that forced a format such as JSON or YAML, which Claude 4.6 and later models and Claude Mythos Preview no longer support on the last assistant turn. Before adopting the feature, try asking the model to conform to your structure. Newer models can match complex schemas reliably when told to, especially if your code retries.